reddit-ads-objectives-experiments is a skill included in Reddit Ads Optimizer – Automations.app, a plugin in the Claude marketplace on claude.com. According to the listing, it has two jobs. The first is to choose a measurable Reddit Ads objective, and the second is to draft a one-variable comparison. It is among the nine read-only skills that make up the plugin.